**Context in a prompt for Claude**

Context is the background information that surrounds a request, and a prompt for Claude should contain as much of it as possible. Providing it is one of the principles for getting a helpful answer from Claude. A user asking Claude for help with a speech, for instance, can include the occasion, the audience and the points to cover along with the request itself.